For turning templates into videos, social posts, carousels, ads or PDFs and then getting them posted or scheduled, the Claude marketplace lists a plugin called Orshot. The templates it builds from are Orshot templates. According to its marketplace listing, the plugin covers both steps: making the content first, then posting and scheduling it.